Since upgrading, a recruiting platform has changed sign-in issuers, dropped a group's role, replaced a credential and turned on the egress gateway. The team is about to go back a version using untouched pre-upgrade configuration.

In a self-hosted Claude Managed Agents rollback, those old files can hand back access that was taken away later. Four changes need repeating in them:

* Overwrite `auth.issuers` with its current value, or one person might be able to pass as another.
* Delete any access the new files don't permit, such as a group's role or an allowed host.
* Update every credential that was replaced during the upgrade or after it.
* Turn the egress gateway on if it was enabled after the upgrade, or sandboxes regain the network access they had earlier.

The recruiting team made all four kinds of change, so each edit applies.